Evidence that never reaches the conversation can't count toward a completion condition in Claude Code. The model that judges the condition has no independent way to execute a command or open a file; it reads what Claude has shown. A condition like "All tests in `test/auth` pass" fits this limit, since Claude runs those tests and their outcome lands in the transcript. Whenever you write a condition for `/goal`, pick one that Claude's output can prove to this evaluator.